**Q: Which setting switches Claude Managed Agents to a sandbox that we host, and what are we signing up for?**

The feature is called self-hosted sandboxes. It uses a config whose type is `self_hosted`, written in shorthand as:

```
config: {type: self_hosted}
```

The setup also uses `ANTHROPIC_ENVIRONMENT_KEY`.

As for the commitment, four security areas become yours as the customer: hardening, egress, key custody and trust boundaries. Assign an owner to each before rollout. The Managed Agents docs on platform.claude.com have two relevant pages, one on self-hosted sandboxes and a separate one on their security. The second lays out what the customer owns against what Anthropic cannot do.